Users of a home-repair chat app often type "answer in 40 words." The developer, who builds on Claude Opus 5.6, wants to know whether that cap should carry into later turns, and what happens when a short answer about wiring needs a warning.

Anthropic's sample word-limit system prompt for Claude Opus 5.6, intended only for strict limits, addresses both points in its closing sentences:

```text
A limit given with one request covers only that reply, and one set for the whole conversation holds for later replies until the user asks for something longer. Go over a limit rather than leave out safety information.
```

Under this text, a one-off "40 words" applies to a single reply. A request such as "keep every answer to 40 words" persists until the user wants more. Claude Opus 5.6 can still exceed the cap to include safety information, so the app's layout should tolerate an occasional longer reply.